Sending a `try:`/`except:` block to a MicroPython REPL one line at a time makes the prompt pile up indentation without end. The way around it is paste mode: press Ctrl-E, send the whole multi-line block, then press Ctrl-D to run it. The m5-onboard skill, which provisions M5Stack ESP32 devices in Anthropic's cwc-makers plugin, documents this gotcha and wraps the sequence in `mpy_repl.py`.